**I want to check skill IDs with a regex before calling Create Skill Version on the Claude API. They're always `skill_` plus a fixed number of characters, right?**

Don't rely on that. In `POST /v1/skills/{skill_id}/versions`, the `skill_id` path parameter is a string that uniquely identifies the skill. A value such as `skill_01JAbcdefghijklmnopqrstuvw` shows what an ID can look like, but the format and length of skill IDs may change over time. A pattern that hard-codes today's prefix or character count could reject a valid ID later. Store the ID as an ordinary string and place it in the path unchanged when you create a new version of the skill.